**One employee or many: how termination-review treats each**

The termination-review skill in Anthropic's employment-legal plugin (claude-for-legal repository) covers both single terminations and larger reductions. Several of its instructions to Claude change with the size of the action.

| Topic | Individual termination | Group termination or larger reduction |
|---|---|---|
| Termination notices | Research jurisdiction-specific notices, such as state unemployment, continuation coverage beyond federal COBRA, and benefits continuation | The same research applies |
| Mass-layoff or plant-closing notice | Raised only if the termination is part of a larger reduction | Research the federal WARN Act and any state "mini-WARN" law or local ordinance; thresholds and notice periods differ |
| Release, employee 40 or over | OWBPA affects the consideration period, revocation period and required advisements | The same items, plus decisional-unit disclosures |

OWBPA is the federal law that, as the skill describes it, imposes release requirements for employees aged 40 or over. No number of days appears in the table because the skill gives none. It says the consideration period differs between an individual termination, a group reduction in force (RIF) and a group exit incentive, and that the employee's age and the number of employees affected also bear on the rule. Claude is to research the operative rule for the exact situation, along with state-law analogs, and cite primary sources instead of quoting a day count from memory.

Both cases end at the same term-day checklist in the default memo template. Its severance line reads "Severance agreement (if applicable) with the consideration period required for this specific situation". The other items are a final paycheck in the correct amount delivered per the researched rule, COBRA or state-analog continuation-coverage notices, the state unemployment notice, and coordination of property return and access cutoff.